**Why changing the system prompt breaks a Claude Code mod's cache**

A Claude Code mod may set its only cache breakpoint in the user message and still lose the cache by varying its system prompt from call to call. The Claude API caches the prefix, everything from the start of the request up to the breakpoint, and the system text sits ahead of the user text in that span. So one breakpoint caches both, and any change to the earlier part causes a miss. In `$.model.complete`, the earlier field is `system` and the later one is `prompt`.